**Q: We have a plugin that our engineers must use, but the sales team shouldn't see it at all. I assumed plugin settings apply to the whole company. Is there a way around that?**

Plugin access doesn't have to be uniform. On a Claude Enterprise plan, admins can use groups (collections of members, such as a team) to control plugin access in chat, Cowork, and Claude Code. Every plugin in your organization's marketplace can carry group-level overrides, and an override gives members of a specific group one of four states: "Available to install," "Installed by default," "Required," or "Not available." In your case, set the plugin to "Required" for an engineering group and to "Not available" for a sales group.